**Following one token from signature to session history**

An agent running on self-hosted Claude Managed Agents needs to read tickets from an MCP server that an OAuth authorization server protects. With workload authorization grants (WAG, in beta), nobody supplies the token for that call. Here is the path that the credential travels, and who can act at each stage.

**1. Signing.** The Managed Agents server produces a grant, which is a short-lived JSON Web Token (JWT). It signs the grant with the key configured under `agent_identity` in the settings file. The issuer and that key may be used by this deployment alone. Possession of the key is enough to sign as any agent at all, and a copy that leaks stays usable until every authorization server has dropped it.

**2. The subject.** Grants are part of agent identity, so the JWT names the agent and does not name a user. As a result, the person behind a session matters in a different way: anyone able to start the agent's sessions, or send messages to them, is exercising the agent's access.

**3. The trade.** Your server presents the grant to the authorization server in front of the MCP server and receives an OAuth access token. Each agent gets a token of its own.

**4. Delivery.** Once the MCP server receives the token, its operator's software decides what happens next. It can use the token, hand it to another party, or place it inside a tool result.

**5. The record.** Tool results join the session history, so a token written into one lands there as well. For this reason, list an MCP server only when you trust whoever operates it.